Who acts when automated review flags a conversation? A retailer asks this of the vendor of its inventory-forecasting chatbot, which runs Claude on Amazon Bedrock. The retailer holds the storage bucket and wants a written procedure for its staff.

Under Enterprise Frontier Safeguards (EFS), which keeps retained prompts and responses in customer-controlled storage, the work falls to whoever holds the bucket, here the retailer. When automated review finds possible misuse, a Safety Case file appears in the bucket under `review-cases/` and lists the flagged transcripts. The procedure has two steps:

1. Read the transcripts and investigate the Safety Case.
2. Save a response as `review-responses/CASE_ID.json`, replacing `CASE_ID` with the Case's ID, within 7 calendar days of the Case's arrival.

The deadline counts calendar days, so weekends use up the time. S3 event notifications on `review-cases/` and `review-notices/` keep a Case from going unnoticed.